**`session_rate_limited_error` and `session_creation_rejected_error`**

Both of these error types on a Managed Agents deployment run (beta, Claude API) report a rejected session creation, for different reasons. `session_rate_limited_error` means rate limiting caused the rejection; the deployment's schedule keeps firing, and subsequent runs may succeed. `session_creation_rejected_error` means the session create request was turned down with a validation error that is non-retryable.

```json
"error": {
  "type": "session_rate_limited_error",
  "message": "message"
}
```